An audiobook narration tool needs one unbroken chapter of text from Claude. Its old approach stitched the end of one reply to the start of the next, which left repeated or missing syllables at the seam.

Resumable Messages (Claude API beta, header `resumption-2026-10-08`) remove the stitching. Suppose a `text` block is cut at `max_tokens`. The paused response leaves it out of `content` and shows it in `incomplete_content`:

```json
{ "type": "incomplete_text", "text": "An ind", "citations": null }
```

That item is for information only and isn't sent back. The application resends the request with the complete blocks and the token from `stop_details.resumption`. Once the block completes, it arrives in `content` whole, with its output from every request, including the opening "An ind". The client never joins two parts of a block. If the last response stops inside a block with no token, `content` omits that block and can be empty.